**Q: Order by Cash App plugin for Claude: which tools, exact names?**

The Claude marketplace listing for Order by Cash App, a plugin for local food ordering inside a Claude conversation, names seven tools:

- `discover-nearby-restaurants`
- `get-multiple-menus`
- `get-restaurant-ordering-view`
- `get-single-menu-view`
- `get-single-menu`
- `create-cart`
- `app_create-cart`

Two pairs are easy to confuse. `get-single-menu` and `get-single-menu-view` are listed as separate tools, and so are `create-cart` and `app_create-cart`. Six of the names use only hyphens between words, while `app_create-cart` has an underscore after `app` and a hyphen between `create` and `cart`.